`/code-review`, the command of Anthropic's code-review plugin in anthropics/claude-plugins-official, writes its review summary to the terminal. It lists each issue with a brief description, or states "No issues found. Checked for bugs and CLAUDE.md compliance." Without the `--comment` argument it stops there and posts nothing to GitHub. When `--comment` is given and there are no issues, it posts a summary comment using `gh pr comment`. When `--comment` is given and issues exist, it goes on to post inline comments.

```bash
/code-review --comment
```